A data analyst named Priyanka set `permissions.defaultMode` to `default` in `~/.claude/settings.json`, yet her new Claude Code conversations in VS Code keep opening in Accept edits. She is puzzled about which choice wins.

The permission mode decides what Claude can do without asking. The Claude Code VS Code extension starts each new conversation in the first of these that applies:

1. The `claudeCode.initialPermissionMode` VS Code setting.
2. The mode last chosen in the mode indicator, if that was Manual, Accept edits, or Auto.
3. `permissions.defaultMode` from managed settings or `~/.claude/settings.json`.
4. The built-in default for the plan, provider, and organization settings.

Priyanka picked Accept edits in the indicator last week, so item 2 outranks her file. She can pick Manual in the indicator or set `claudeCode.initialPermissionMode` to `default`. Had she chosen Plan or Bypass permissions, that choice would have lasted for one conversation only.